An e-commerce support lead ran his test suite once after merging two bots, saw everything pass, and wants to ship. Anthropic's experience, reported in its October 2026 article on folding subagents, argues for more runs. When Anthropic folded one subagent into another on a sample support agent, latency dropped, but a process that had been passing broke. The main agent held the order lookup tool and answered by itself, never asking the shipping specialist for the delivery date. That break appeared in only one run out of two. Anthropic therefore advises running each eval task more than once. Before each change, it also says to confirm the eval contains a task for every chain of agents that runs together in production and a task for every rule the agent must not break.